Tomás inherited a teammate's project along with a one-line setup note that he cannot parse:

```bash
claude mcp add documents uv run main.py
```

He guesses that `documents` might be a folder or a required keyword, and he is unsure where one part of the line ends and the next begins.

The line adds an MCP (Model Context Protocol) server to Claude Code. An MCP server is a program that supplies Claude with extra tools, prompts, or resources. After `claude mcp add` come two arguments. The word `documents` is only the server's name, and any other name would have been allowed. Everything after it, `uv run main.py`, is the command that starts the server. Tomás should run the line with no Claude Code session open, then restart Claude Code, which connects to the `documents` server automatically.